# Code review: a script that updates the IP allowlist

The script below calls the Claude API's Replace IP Allowlist endpoint, part of a beta for Claude Enterprise and Claude Console organizations (not those managed through a cloud provider). A deploy job switches traffic as soon as it returns.

```bash
curl https://api.anthropic.com/v1/organizations/ip_allowlist \
    -H 'Content-Type: application/json' \
    -H 'anthropic-version: 2026-10-21' \
    -H 'anthropic-beta: admin-ip-allowlist-2026-10-22' \
    -H "Authorization: Bearer $ANTHROPIC_API_KEY" \
    -d '{"ip_ranges": ["10.0.0.5/24", "10.0.0.0/24", "2001::/16"],
         "ip_ranges_version": "<version from the read>"}'
```

**Request shape: fine.** The URL, headers and both body parameters are correct, and `anthropic-version` could be dropped because it is optional.

**Duplicate network.** `ip_ranges` takes IPv4 or IPv6 CIDR ranges or single addresses, and must name every range to keep. `10.0.0.5/24` normalizes to `10.0.0.0/24`, so the first two entries are one network. Expect 400 `ip_allowlist_duplicate_range`.

**Range too wide.** The newly added `2001::/16` exceeds the IPv6 limit of `/32` (IPv4 stops at `/8`) and triggers 400 `ip_allowlist_range_too_broad`. If the array is later generated, remember that growing the list beyond 1,000 ranges returns 400 `ip_allowlist_too_many_ranges`, although the array's `maxItems` is 5000.

**Traffic moves too early.** A change usually needs up to about 15 minutes, possibly more. During that window new ranges can be refused and removed ones still accepted, so the deploy job must wait.

**If this moves to an SDK.** An SDK can retry by itself, which means a reported error can come after an attempt that applied. The error path should pause a few seconds and read the list before trying again.